**Agent SDK credit amounts on Pro and Max**

*Pro vs. Max: how much Agent SDK credit per month?*

Pro gets $20 a month, Max 5x gets $100, and Max 20x gets $200. These amounts are the monthly Agent SDK credit, available starting June 15, 2026, which pays for Claude Agent SDK usage and for the `claude -p` command, the non-interactive mode of Claude Code. If you're comparing plans for automation work, Max 5x carries five times the Pro credit and Max 20x carries ten times the Pro credit. You have to claim the credit once through your Claude account, and it then refreshes each billing cycle with no rollover of unspent amounts.